Jailbreak defenses such as harmlessness screens and input validation strengthen a customer service chatbot built on Claude. They prevent users from exploiting model vulnerabilities in order to generate inappropriate content. Anthropic characterizes Claude in general as inherently resilient to misuse, out-of-scope queries and inappropriate responses, and it still lists these methods as additional steps to take when deploying a chatbot, especially in customer service scenarios.